A new client walks into a clinic holding an eviction notice, and the student interviewing her, Rosalind, is afraid the date on it will end up in her notes and nowhere else.

The legal-clinic plugin (anthropics/claude-for-legal) links its intake and drafting skills to its /deadlines skill for this reason. When `/client-intake` surfaces a timeline urgency, such as an eviction notice date, an asylum filing deadline or a hearing date, it offers to run `/deadlines --add` with the fields pre-populated. Rosalind confirms the entry and adds it.

The same connection exists later in the case. When a filing draft in `/draft` references a deadline, for example an answer due date or an objection window, the plugin offers to add that deadline too.